**Q: In Compliance API remote session messages, a Slack post from a Claude session has `authority: "world_event"`. Shouldn't that be `peer_agent`, since a bot sent it?**

`world_event` is correct, because `authority` says how the session treats the event, not who sent it; `sender` covers that. The field belongs to a `delivery` of type `poll_event`, an event delivered with or without a Poll tool call: another person's Slack message, another bot's post, a wake-up, or an event from a subscribed source. Its values:

- `human_principal`: a person trusted to direct the session on its user's behalf.
- `human_other`: a person not treated as directing the session for this event.
- `peer_agent`: treated as another agent.
- `world_event`: treated as something observed rather than sent.

Null means the server recorded none, or a class this API version does not list.